**Tasks that need no orchestration**

Two questions settle the approach for most work in Claude Code or the Claude Agent SDK: does the task fit in one context window, and can it go without independent verification? If the answer to both is yes, neither specialized subagents nor a dynamic workflow (a script coordinating many agents) is called for. A single agent should handle it, and this case covers the majority of tasks.